A horoscope app keeps a settings file where the creativity value has always been 1.0, and every request to Claude copies it in. The developer switches the header to `anthropic-version: 2026-10-21` and gets a 400 error, then tries to work out which number is allowed.

No number is. In Claude API version `2026-10-21`, a Messages or Message Batch request that contains `temperature`, `top_p` or `top_k` fails even at the parameter's default value, so the fields must be deleted:

```bash
curl https://api.anthropic.com/v1/messages \
  -H "x-api-key: $ANTHROPIC_API_KEY" \
  -H "anthropic-version: 2026-10-21" \
  -H "content-type: application/json" \
  -d '{
    "model": "claude-opus-5-6",
    "max_tokens": 1024,
    "messages": [{"role": "user", "content": "Write a horoscope for Leo."}]
  }'
```

With the parameters absent, the request samples with their defaults, including a `temperature` of 1.0. A `2023-06-01` request that omits them does the same, so this app's sampling is unaffected.